**Q: I assume Brendan MacLean's Claude Code skills for Skyline each carry a full copy of the relevant docs. Is that how he does it?**

No, he does the opposite. MacLean, principal developer of the Skyline protein analysis software at the University of Washington's MacCoss Lab, writes his skills on a principle he calls "reference do not embed." A skill is a package of capability or expertise that an agent such as Claude can load. Each of his skills points into a central documentation knowledgebase instead of duplicating what that knowledgebase says. Because the content stays in one central place, the skills remain lightweight and are easy to maintain.